`requires_action` is the one idle stop reason that never ends a reconnect attempt for a Claude Managed Agents session (beta). In the C# SDK its type is `BetaManagedAgentsSessionRequiresAction`:

```csharp
done = idle.StopReason.Value is not BetaManagedAgentsSessionRequiresAction;
```

Here `idle` is a `BetaManagedAgentsSessionStatusIdleEvent`. A reconnecting client stops when the newest status event is an idle with any other reason, provided that no `user.message` or `user.define_outcome` event follows it. It also stops when the session is `terminated`. Reading on in either situation is pointless, since the stream would send nothing to end the loop.